**Finding out who ran an Office agents session without user attributes**

To learn which person was behind some Office agents activity when the add-in authenticates through Amazon Bedrock, Google Vertex AI, or a gateway, the trace data has to be combined with outside records. Spans that reach a custom OpenTelemetry collector from these direct provider deployments lack user identity attributes. An administrator closes the gap by matching a session against identity provider logs, after narrowing the spans to that session with the `session.id` attribute and identifying the file through `document.url`.